A triage job that came out dearer with caching enabled than without it, and never read a single token back from the cache, had one cause in Anthropic's measurements on Claude Sonnet 5. On August 18, 2026, the 20-issue job averaged $4.24 USD per run with the 5-minute cache, and repeating the identical configuration later produced $4.28 USD. The cause was 25 tokens: a status line placed at the very start of the system prompt.